Claude Mythos 5.2's availability has two parts: who and where. Only organizations verified through Anthropic's verification programs can use it. They can reach it on the Claude API, Amazon Bedrock, Claude Models on Google Cloud (Anthropic managed and Google managed), and Claude in Microsoft Foundry. The ID is `claude-mythos-5-2` on all of these but Amazon Bedrock, where an inference profile ID such as `global.anthropic.claude-mythos-5-2` is used.